**The Claude compliance feed shows a member losing their Smart Reports permissions, yet none of our admins say they did it. How is that possible?**

Smart Reports can do that itself. The activity `claude_insights_resource_access_updated` records a change to a member's delegated scope, meaning the directory groups, or the values of one directory attribute, that the member may run Smart Reports on.

That scope changes in two ways. An organization admin can set it or revoke it. Separately, Smart Reports, acting as a system actor, revokes it when the member leaves the organization. If the person has left, the second case fits what you found. To list these events:

```
GET /v1/compliance/activities?activity_types[]=claude_insights_resource_access_updated
```